A long contract sent to Claude Haiku 5.5 can land on either side of the 100,000-token line, and prompts above that line are billed at the model's higher long-prompt prices. To find out which side a particular document falls on, measure it with the Claude API's token counting feature, specifying `claude-haiku-5-5` as the model, and compare the resulting count with 100,000.